# Writing Regression Tests for an Append-Only Request Builder (Python)

A harness for Claude Opus 5.5, a Claude API model with preserved thinking, loses earlier reasoning or gets an error when it alters the `system` prompt, `tools` or messages that preceded a `thinking` block. Many such edits can be caught offline by comparing two consecutive request bodies from one conversation.

```python
def check_pair(prev, curr, boundary=None):
    if boundary:
        return
    assert curr["system"] == prev["system"]
    old = prev["tools"]
    assert curr["tools"][:len(old)] == old
    for tool in curr["tools"][len(old):]:
        assert tool.get("defer_loading") is True
```

The first assertion enforces a frozen prompt. The bytes rendered when the conversation began are saved with it and resent every time, so run the test across a simulated restart, deploy, template update and client upgrade.

The second assertion catches edited tool entries. Descriptions and schemas stay fixed for the conversation's life, and a version string, date, live listing or refreshed token embedded in a description counts as a re-render.

The loop checks late arrivals. Appending is safe only with `defer_loading: true`, because an unreferenced deferred tool is outside the compared prefix; a non-deferred tool must never be added mid-conversation. A companion test should confirm that a `tool_addition` block in an appended `role: "system"` message announces the new tool (beta `mid-conversation-tool-changes-2026-07-01`).

The `boundary` argument comes from the harness's own logs. A fresh render is legitimate in three places: a new conversation, a reset invoked by the user, and a request after compaction that sends no thinking blocks. Recording these events in the logs keeps the expected difference from being reported as a bug.